# Help Desk Reply: "My Cleanup Script Can't Find `delete`"

**Ticket.** Our Python script loops over everything in our Claude Managed Agents (beta) project and calls `delete`. It works for sessions and vaults, but there is no such method for agents or for memory versions. What should it call?

**Reply.** The removal methods are not the same on every resource, so the script needs four branches.

| Removal available | Resources |
| --- | --- |
| `archive` only | Agents, Session Threads |
| `delete` only | Session Resources, Files, Skills, Memories |
| `delete` and `archive` | Environments, Sessions, Vaults, Credentials, Memory Stores |
| neither (`redact` instead) | Memory Versions |

Sessions and vaults worked because they sit in the third row.

For agents, the available call is `client.beta.agents.archive`. Please review what the script selects before you run it, since archiving an agent is permanent. The agent turns read-only, and no new session can reference it, although sessions that already exist continue. No unarchive operation exists, and because agents lack `delete`, archiving is the only removal there is.

Memory versions are a separate case. A memory store holds memories and memory versions, and the three resources follow three different rules. The store can be deleted or archived. A memory can be deleted with `client.beta.memory_stores.memories.delete` but cannot be archived. A memory version supports neither action; its methods are `list`, `retrieve` and `redact`, and the last is called as `client.beta.memory_stores.memory_versions.redact`.

If any part of the script sends raw HTTP, note that memory store endpoints use the beta header `agent-memory-2026-07-22` in place of `managed-agents-2026-04-01`, and sending both on one memory store request returns a 400. The Python SDK sets the right header for you.